A game studio has a dozen off-topic Slack channels, all starting with `fun-`. Staff keep inviting Claude into them, and Tomás, the studio's admin, keeps removing it by hand.

The fix in Claude Tag, Claude's Slack integration, is the **Blocked channel patterns** list. It's in the **Channels** group on the **Advanced** tab of the **Slack** page, or of a workspace's page, under **Claude's access > Channels**. Once Tomás adds `fun-*`, Claude won't read or respond in a channel whose name matches, even if someone invites it. Some Enterprise Grid setups are an exception, and there a blocked pattern alone can't be relied on.

When Claude is added to or @-mentioned in a blocked channel, it posts a notice that an admin has blocked it there and otherwise stays silent. In a Slack Connect channel, one shared with another company, it posts no notice.